**When a marketplace pin is required**

A pin, meaning a full commit SHA in `ref` or a `manifestSha256` value, is mandatory for automatic installation in two cases in Claude Desktop on 3P. The first is a `url` marketplace on a host that Claude Desktop lists as public. The second is a git repository on such a host, if the repository is public or the entry carries no credential. Four of Anthropic's marketplaces are exempt when their entry has no `ref`. An entry that needs a pin and lacks one behaves as `"available"`, so users install the plugins they want themselves.